`antwork-campaign` belongs to the Antwork plugin for Claude and is the skill for running a multi-post campaign or launch week through Antwork. A campaign here means a sequence of posts spread over days that build toward a goal, for instance a product launch, an event, a sale or an announcement.